Version 0.1.0 of the sandboxes component in the anthropics/anthropic-cli repository, dated 2026-11-06, added support for running Claude Managed Agents self-hosted sandboxes on Kubernetes. Three pieces arrived in that release: a Helm chart, a dispatcher and a sandbox image. All three serve the same purpose, which is running those self-hosted sandboxes on Kubernetes, and all three were listed as features of sandboxes 0.1.0.